**Q: I want Claude to hand a job to my subagent and wait for the result, but in my VS Code session with Claude Code it won't wait. What's going on?**

Check whether fork mode is on. Fork mode lets Claude start a fork, a subagent that inherits the conversation, on its own, and it brings a restriction with it. While it is on, Claude can't wait for a subagent in interactive terminal, VS Code, or desktop sessions on your machine. The single exception is the `web-fetch` subagent.

You may have the mode on without choosing it, since it is the default from Claude Code v2.1.302, and from v2.1.232 in an interactive terminal session. To turn fork mode off, set `CLAUDE_CODE_FORK_SUBAGENT` to `0`.